**A towing dispatcher that can't go quiet for long**

A roadside towing company relies around the clock on a call-notes summarizer, and its long-lived credential must be replaced. The developer plans to disconnect now and let the company approve whenever someone finds a moment.

That plan leaves the outage open-ended. The company pays through Linked billing in Claude Platform OAuth (beta), and its connection has a refresh token, so relinking starts with an unlink. Billing through the connection is off from that unlink until the app's new code exchange succeeds. The approval alone doesn't end the gap; the back end has to exchange the code as well.

Before touching anything, the developer should agree on a time with a person who holds the Admin or Billing role in the towing company's Claude organization. Unlink, approval and code exchange can then follow one another closely.